The Programmatic Tool Calling (PTC) agent in the Claude Cookbook tutorial published November 24, 2025 analyzed an engineering team's Q3 travel expenses using a mock expense API. PTC is the Claude API capability that has Claude write code to call tools inside the code execution environment. Running on `claude-sonnet-4-6`, the agent consumed 15,919 total tokens over its complete run and finished in 34.88 seconds. These numbers are the measurements from that one example run.